After a weekend spent cracking a hard grid problem, a hobbyist programmer wants to record his result in the plugin's notes on building optimal examples, so that it is there next time. He drafts a line giving the problem's name and its final value.

That line does not belong in `known_constructions.md`, the "Construction Patterns" reference file of the math-olympiad skill in the GitHub repository anthropics/claude-plugins-official. The file opens by describing itself as methodological patterns with "No specific problem answers." Its last part is headed "Avoid: storing specific answers here" and states that the file is for construction techniques, not solutions. The instruction is direct: anyone who finds themselves writing "the answer to Problem X is Y" should delete it. What fits the file is the method behind his result, written as a general pattern like its existing entries on spread vs cluster or the moment curve.